Priority Tier and fast mode have opposite answers for Claude Fable 5.2 and Claude Mythos 5.2. Neither model is supported on Priority Tier. Both models do support fast mode, specifically in Messages API requests. The platforms that offer fast mode are listed separately for each model, so support on a given platform needs to be checked for the model in use.